**One reason a case shows no `W/OUT` score or `Δ`**

A case in a Claude Code plugin eval that lacks both its no-plugin score (`W/OUT`) and the score difference (`Δ`) ran in a single arm. One cause is that Claude Code couldn't locate a plugin for that case. When `claude plugin eval` is given a path as its target, a case with no plugin found falls back to one arm by default. Other causes are passing `--ablation none`, or a `context.history_file` case run against a path target.